**Is there an undo after a plugin is removed through the API?**

No undo exists. A Claude Enterprise plugin removed through the Plugins API takes its full version history and every stored file with it, just as it would if an administrator deleted it in claude.ai. Reads stop finding it and members lose it once the call returns. A team that only wants to discard one build cannot do so, since versions are not individually deletable. The request behind all this is `DELETE /v1/organizations/plugins/{plugin_id}`, which requires the `write:plugins` scope.